# How to read RBAC Roles in Terraform and refer to them reliably

This guide uses `anthropic_beta_rbac_roles`, a data source in the Anthropic Terraform provider that lists RBAC (role-based access control) Roles. The provider is in public beta, so breaking changes may require configuration updates.

## Step 1: Decide how many roles to fetch

To fetch every role, leave out the optional `max_items` argument:

```hcl
data "anthropic_beta_rbac_roles" "all" {}
```

Writing `max_items = 0` has the same effect, since both an unset value and 0 fetch all items. To cap the result, give `max_items` the maximum number of items to fetch:

```hcl
data "anthropic_beta_rbac_roles" "capped" {
  max_items = 10
}
```

The second block fetches at most 10 items. `max_items` is a Number and is the data source's only argument.

## Step 2: Store `id`, not `display_name`

The roles appear in the read-only `items` list. Each has a `display_name`, which is the role's name, and an `id`. On a built-in role, `display_name` holds Anthropic's name for the access that the role grants, and Anthropic may change it. Keep the `id` whenever the reference to a role has to last.

## Step 3: Check each kind of role explicitly

An item's `source` attribute reports whether the role is built-in or custom through its nested `built_in` and `custom` attributes. To find custom roles, look at `custom` itself. Do not collect every role that is not `built_in` and label it `custom`, because the provider's documentation says that more values of `type` may be added.